The 400 error from the prefix check tells a Claude API caller, on a model with preserved thinking, that something earlier in the conversation changed and the thinking after it is invalid. Libraries, proxies and gateways should not hide this error. When other people's requests pass through such code, its rewrites alter their conversation history, and those people might have no way to see the alterations or to correct them.